**Review Comments on a Draft Checklist for Sharing Claude Code Sessions**

A teammate proposed this checklist for sharing Claude Code cloud and Remote Control sessions:

> 1. Skim your prompts and Claude's replies.
> 2. Ignore cards and widgets, since they're only summaries.
> 3. Confirm the session's own repository is fine to show.

**On item 1.** Skimming messages covers too little. Recipients also see Claude's thinking, added images, attached file names, and every tool call with its result: file contents Claude read, wrote or edited, and commands run by you or Claude, with output. A token printed by a command is as visible as one pasted into a prompt. Replace this item with a pass in the **Verbose** view, which expands tool calls. On claude.ai or in Claude Desktop, open the **⋯** menu after the session title, select **View options** or **Transcript view** (under **More** if neither shows), then **Verbose**. Where Claude used subagents, each one has a row in the conversation that must be opened to read its work.

**On item 2.** This is wrong. The tool inputs and results behind connector widgets and artifact cards are readable by recipients. When something stays a card even in **Verbose**, like the `/code-review` findings list, assume the input and result behind it can be read.

**On item 3.** The session's repository is only one origin of content. Add a check for GitHub search results, which may come from private repositories that recipients can't open themselves; for connector results such as emails, documents and Slack messages; and for web pages Claude read and screenshots it took.